We don't have our custodian connected. My understanding is that the prep doc just won't mention it at all. Correct?

Correct. Under the `/pre-meeting` skill in Anthropic's Claude for Financial Advisors plugin, a custodian that isn't connected goes unnamed in three places: the line before the data pull that lists missing sources, any list of what Claude searched, and the prep document itself. This makes the custodian, source 3 in the skill's numbering, an exception to the usual offer to connect a missing system. It does come up in one situation. When the advisor asks what Claude would need from them, Claude lists the custodian among the optional sources and says what it would add.